# How to archive a Managed Agents session on the Claude API

Managed Agents, a beta part of the Claude API, has an Archive Session endpoint that archives one session. The steps below use curl.

**1. Find the session ID.** The endpoint is `POST /v1/sessions/{session_id}/archive`. Its only path parameter, `session_id`, is a string. An example session ID is `sesn_011CZkZAtmR3yMPDzynEDxu7`. Store yours in the shell variable `SESSION_ID`.

**2. Put your API key in `ANTHROPIC_API_KEY`.** The request passes it as a bearer token in the `Authorization` header.

**3. Send a POST with no body.**

```bash
curl https://api.anthropic.com/v1/sessions/$SESSION_ID/archive \
    -X POST \
    -H 'Content-Length: 0' \
    -H 'anthropic-version: 2026-10-21' \
    -H 'anthropic-beta: managed-agents-2026-04-01' \
    -H "Authorization: Bearer $ANTHROPIC_API_KEY"
```

The session is identified entirely by the URL, so the command carries no JSON payload, and it declares the empty body with `Content-Length: 0`. Two headers select the API version and the beta: `anthropic-version: 2026-10-21` and `anthropic-beta: managed-agents-2026-04-01`. The same pair of values appears in the reference requests for Claude Platform on AWS and for Google Cloud (Anthropic managed).

**4. Read the response.** A 200 response contains a `BetaManagedAgentsSession` object, which is the representation of a Managed Agents session. You can recognize it by `"type": "session"`, and its `id` field holds the session ID.